A platform engineer has been asked to move a prototype assistant into live use on Google Cloud, and she wants to hear how Anthropic and Google Cloud think about keeping such a system checked and recorded once real work depends on it. The on-demand webinar "Claude on Google Cloud: Monitoring and Securing Agents at Scale" is aimed at that stage. It is a technical session from Anthropic and Google Cloud about running Claude agents in production. Its content has three parts: building the agents with the Claude Agent SDK, applying guardrails at every tool call (each moment the agent invokes a tool to act), and sending traces and audit events into Google Cloud Observability. The featured speakers are Roy Arsan of Anthropic's Applied AI group and Ivan Nardini, Developer Relations Engineer (AI/ML) at Google Cloud.